For months, the log of Rashid's membership sync at a language school showed the same harmless failures. The school's staff spreadsheet lists its two Claude Console admins under an ordinary role, the script asked the Admin API to change their roles to match, and the requests were rejected. He learned to ignore those lines.

Those failures can no longer be counted on. On January 7, 2027, the Admin API gained the ability to manage admins in most Claude Console organizations. A request to remove an admin, or to change an admin's role, used to fail and can now succeed.

Before the next run, Rashid should check exactly what the script sends for admins. He can correct the spreadsheet so that the admins' roles are right, or make the script skip admin accounts. Any script that syncs members from another system needs the same review.